Wherever a differentiated Social Studies lesson states its standard, the wording should match the Learning Commons Knowledge Graph word for word, in every piece of output. Meeting that rule starts at lookup time: from the resolved standard, Claude is to take the exact statement text along with two fields, `code` and `caseIdentifierUUID`. The second field is an identifier kept on hand because later Knowledge Graph calls need it. These instructions come from `k12-lesson-differentiation`, the skill in Anthropic's k12-teacher-skills repository for adapting a lesson into below-, at- and above-proficiency tiers.